A backend team lead wants to know whether the forty third-party packages in her service carry terms that could block a release. She also has a small internal tool she would like to publish.

Both questions are covered by the `oss-review` skill, part of the `ip-legal` (IP Counsel) plugin in Anthropic's GitHub repository anthropics/claude-for-legal. It runs an open source license compliance check on one of three things: a dependency list, a single library, or outbound code, meaning code the team plans to release as open source. It is meant for reviewing a manifest, an SBOM (software bill of materials) or a repo for copyleft obligations and license compatibility, for answering whether a library can ship, and for preparing code to be open-sourced. Like every output of the plugin, the result is a draft for attorney review and is not a legal conclusion.